A team built a recipe-planning app against an agent service that Anthropic runs, authenticating with a Claude API key. They are now standing up their own copy of that service, and a developer is wondering what the app should authenticate with and where that secret comes from.

In self-hosted Claude Managed Agents, where you run the server, its database, and the sandboxes, the answer is the server API key. Setup generates it. For requests to your server, it does the job that a Claude API key does with the hosted Managed Agents service.

Your server has the same API as the hosted service, so the SDK and the `ant` CLI work with it. The recipe app presents the generated server API key. A Claude API key can still have a place in the deployment as the inference credential, which the server holds for its model calls.